A product manager at a language school is planning next year's work. The school has a browser portal, a phone app and a desktop client, and it would also like an unattended process with no screen that sits in on classes. He asks whether one Zoom toolkit reaches all four.

According to the `build-zoom-meeting-sdk-app` skill in the Zoom plugin in Anthropic's anthropics/knowledge-work-plugins repository, the Zoom Meeting SDK does: it embeds the full Zoom meeting experience into web, mobile, desktop and headless integrations. The portal is the web case, the phone app is mobile, the desktop client is desktop, and the screenless process is headless. The skill notes that the Meeting SDK uses Zoom's UI as the base with customization on top, unlike the Video SDK, where the developer builds the UI from scratch.